Someone who has text-to-speech audio and wants people to assess it can have paid human listeners judge that audio blind. The Claude marketplace on claude.com carries a plugin for this job, and its full name is Woodstitch — Human TTS & Voice AI Evals. In the words of its listing, "Paid human listeners judge your text-to-speech audio blind."